# Decision guide: a user reports that a conversation is too long in Claude Desktop on 3P

This guide is for help desk staff who support Claude Desktop on third-party (3P) through an LLM gateway.

**Does the error mention `automatic compaction failed`?**

- *Yes.* The session tried compacting, which shortens the conversation by summarizing it, and the summary request failed. The user sees the card `Your context window is full`, which in the Claude tab continues with `Couldn’t compact this conversation to free up space. Try again, or start a new session.`
- *No.* For a plain `Prompt is too long`, or the gateway's own request-too-large error shown in the session, check the gateway requirements for usage fields and for error forwarding first.

**Is the conversation gone after a failed compaction?**

It is not. Once the cause is fixed, the user's next message in the same session retries compaction.

**Which tab is the user in?**

- *Code.* The session has already run `/compact` itself, up to two times, before showing the card. When one of those runs succeeds, Claude continues without any action from the user.
- *The Claude tab, cause fixed.* **Try again** compacts the conversation and finishes the stopped turn.
- *The Claude tab, summary requests still failing.* **Go back** removes the user's last message and returns its text to the message box, so the user can continue with a smaller request.

**Do sessions compact near 200K tokens?**

On a routing alias or another model ID that sessions don't recognize, an administrator can declare a larger window, provided the model accepts more. The user then relaunches Claude Desktop and starts a new session. Where `supports1m` is already set or the model is already marked, confirm that the gateway accepts the header value.